**From random bytes to a Zoom Apps code challenge**

To get the challenge that accompanies a Zoom Apps authorization request, a Node.js backend starts from a random secret and hashes it. It draws 32 random bytes and hex-encodes them, then computes a SHA-256 digest of that string in `base64url` form:

```javascript
const crypto = require('crypto');
const verifier = crypto.randomBytes(32).toString('hex');
const challenge = crypto.createHash('sha256').update(verifier).digest('base64url');
```

These two values, `verifier` and `challenge`, form the PKCE (Proof Key for Code Exchange) pair, generated this way in the Zoom Apps SDK OAuth reference of the partner-built Zoom plugin for Claude.